**Q: Why are my `--agents` definitions doing nothing when I start Claude Code in safe mode? There isn't even an error.**

That is expected. Claude Code ignores the `--agents` flag entirely in two situations: when you pass `--safe-mode`, which starts a session with customizations disabled, and when the `CLAUDE_CODE_SAFE_MODE` environment variable is set. The subagents you defined on the command line aren't used, and an invalid value doesn't produce the usual `Error: Invalid --agents configuration:` exit.

If you didn't type `--safe-mode` yourself, check whether `CLAUDE_CODE_SAFE_MODE` is set in your environment. To have `--agents` take effect, launch `claude` without the flag and without the variable.